**Joining a team that already runs self-hosted agents**

A new engineer whose Claude Console organization was already granted access to self-hosted Claude Managed Agents has two things to do: sign in to the Claude Console, then switch over to the organization that holds the access. Someone with no such organization follows a different route and asks for access by contacting their Anthropic account team.